An investment banking associate hears that the overnight agent run has finished. She has a meeting in an hour and needs both the slides and the spreadsheet behind them, but nobody told her where they were saved.

The Pitch Agent managed-agent template in anthropics/financial-services puts its artifacts in the `./out/` directory. There are two files:

```
./out/pitch-<target>.pptx
./out/model.xlsx
```

The first is the pitch deck, with `<target>` a placeholder for the deal's target. The second is the model, whose file name has no placeholder. The files are produced via `pptx-author` and `xlsx-author`. Among the template's three leaf workers, `deck-writer` is the only one that holds the `Write` tool.